A marketing team is pressing a company's trademark lawyer for a yes or no on a new product name, and engineering asks whether someone else's patent blocks the launch. He wonders whether he can forward a tool's output as the answer.

He should not. In the IP Counsel Plugin from Anthropic's claude-for-legal repository, `/ip-legal:clearance` and `/ip-legal:fto-triage` (freedom-to-operate triage) are first-pass triage. They produce a research package for an attorney, not a clearance opinion, and the plugin's README says the skill states this on every run. For example:

```
/ip-legal:clearance "APEXLEAF"
```

This returns a knockout-hit list, a likelihood-of-confusion factor analysis and flags for attorney review, which is not a go/no-go. The FTO skill flags references an attorney should read before launch. The lawyer still reviews, verifies and decides.